# Decision guide: what an MCP client does after a scope error

This guide applies to Model Context Protocol (MCP) clients on HTTP-based transports that follow the authorization specification dated 2026-07-28. A scope is a permission attached to an access token, and step-up authorization means requesting a new token with an increased set of scopes.

**When can the error arrive?** Either while the client is first authorizing, or at runtime, when a client that already holds a token receives `insufficient_scope`. For both, the recommended (SHOULD) response is to request a broader token through step-up or to handle the error by some other appropriate means.

**Whom does the client act for?**

| Client | Action | Requirement level |
| - | - | - |
| Acts on behalf of a user | Attempt step-up authorization | SHOULD |
| Acts on its own behalf (`client_credentials`) | Attempt step-up, or abort the request immediately | MAY |

A `client_credentials` client that gives up on the first scope error therefore conforms. A client working for a user is expected to try for the wider token.

**Has this upgrade been tried before?** Clients SHOULD keep track of scope upgrade attempts and SHOULD enforce retry limits. The purpose is to avoid failing again and again on the same combination of resource and operation, so the record of past attempts is what the client checks before starting another round.

**Did the retry work?** Once re-authorization finishes, the original request goes out again with the new authorization. If it succeeds, the flow is over. If it fails, the client may repeat it only a few times in total, and continued failure counts as permanent.